Receiving a tunnel's requests and changing which certificate authorities (CAs) it trusts are separate powers in a Claude Enterprise MCP tunnel, and each has its own credential. Whoever can add or revoke a CA holds a setup token. A tunnel client able to receive any request for the tunnel has connected with a connect token. Both come from an Owner working on the tunnel's page, which requires API key creation to be on. Each value appears a single time and reaches the engineer by way of the organization's secrets manager.